**Q: My plan was to send Claude's spec straight to engineering and let them sort out the "areas of concern" during the build. Is that how the AI-native SDLC playbook does it?**

No, the order is the reverse. In Claude Academy's AI-native SDLC playbook, the flagged concerns in `spec.md` (the requirements and design spec that Claude writes) are what the product owner works through first. They get priority because they are the points an analyst would have escalated in the traditional process.

The product owner takes each concern to its policy owner and resolves it before engineering sees the spec. In the playbook's insurance example, a question about portal access for loss adjusters belongs to security, and a conflict over how to label a payment date belongs to compliance.